**`report.html`, `narrative.md` and `vN/`: the evidence behind a recommendation**

`report.html`, `narrative.md` and the per-round `vN/` files live in the flow directory, `.claude/hillclimb/<flow>/`, of a `/claude-api hillclimb` run. That workflow improves a Claude-powered app by repeatedly changing it and re-running a fixed eval, and each changed version is a variant. Together these files have to let the user verify every number behind the recommended variant with no chat history. Any metric that influences the pick therefore goes on the result rows, into the status table and into the report before the pick is made.